An agent in a Claude Code dynamic workflow may end up on a different model than its script requested. That happens when the requested model is blocked by an `availableModels` allowlist, and a substitute is picked just as it would be for a subagent. If nothing assigns a model at all, the session's model is used. Both outcomes come from workflows sharing the subagent model-selection order, in which a script's model for a stage fills the per-invocation slot.